"Will there be a recap where the old search results used to be?" asks a developer whose genealogy agent digs through archive records for hours. She is choosing a way to shrink its history and expects a condensed note to remain.

The answer depends on which Claude API feature she picks. Context editing prunes: the stale tool results or thinking blocks it clears are removed, not replaced. Compaction, a separate feature, summarizes.

If old archive lookups no longer matter, context editing fits. It is in beta (`context-management-2025-06-27`), called through `client.beta.messages.*` and configured in `context_management.edits`. If she wants a summary, compaction uses `compact_20260112` with beta `compact-2026-01-12`. With pruning, Claude Opus 5.6 and Claude Sonnet 5.6 get no warning before tool results are cleared, so she should test that they save findings to memory in time, or list the tool in `exclude_tools`.